**Constructing `PostgresSessionStore` and calling `ensureSchema()`**

`PostgresSessionStore` is the reference Postgres session-store adapter for the Claude Agent SDK for TypeScript, backed by the `pg` client. Its constructor takes a `pool`. The method `ensureSchema()` runs an idempotent `CREATE TABLE IF NOT EXISTS` and is awaited before the store goes to `query()` as `options: { sessionStore: store }`. The adapter is copied into a project, because it is reference code that is not on npm and not maintained as production code.

```typescript
import { Pool } from 'pg'
import { PostgresSessionStore } from './PostgresSessionStore.js'

const pool = new Pool({ connectionString: process.env.DATABASE_URL })
const store = new PostgresSessionStore({ pool })
await store.ensureSchema()
```